Amara is a blind front-end developer who works in VS Code with a screen reader. When Claude Code answers, stops to ask for permission or hits an error, she wants to hear about it without moving her focus around the panel to check. She also wants a quick way back to an earlier exchange in a long conversation.

Claude Code in VS Code gained this in version 2.1.236, released on August 19, 2026, which added screen reader support for the transcript, the running record of the conversation. The release brought live announcements for replies, permission requests, errors and status changes. It also added per-turn heading navigation, so Amara can move through the transcript one turn at a time by heading. She needs 2.1.236 or later, and this addition was specific to VS Code.